**Q: Flourish plugin for Claude: how many tools, and what are they called?**

The Flourish Connector's listing in the Claude marketplace shows ten tools, each with a name that starts with `flourish_`:

- `flourish_list_templates`
- `flourish_list_visualisations`
- `flourish_get_template_details`
- `flourish_get_visualisation_data`
- `flourish_get_visualisation_settings`
- `flourish_create_visualisation`
- `flourish_duplicate_visualisation`
- `flourish_update_visualisation_data_bindings`
- `flourish_update_visualisation_data`
- `flourish_update_visualisation_settings`

Grouped by the verb in each name, there are two list tools, three get tools, one create tool, one duplicate tool and three update tools. The names use the spelling "visualisation" with an s, although the listing's description writes "visualization" with a z.